**Can I install the `cma-sandboxes` chart for Claude Managed Agents with pure defaults and tune it later?**

No, the install of this chart (Managed Agents is in beta) fails unless three settings are present:

```yaml
platform: generic
egress:
  clusterCIDRs:
    - 203.0.113.10/32
  cmaServer:
    public: true
```

`platform` takes `gke`, `eks`, or `generic` for any other cluster. `egress.clusterCIDRs` lists your addresses that sandboxes must not reach, such as the cluster's Kubernetes API endpoint; private ranges are blocked by the chart already. `egress.cmaServer.public: true` reflects that the Claude API has a public address. Save this as something like `cma-values.yaml`. The chart's install guide describes the cases where `egress.clusterIsPrivate: true` replaces `egress.clusterCIDRs`, and some GKE clusters need a `gke` setting too.